Take a run whose first phase collects failing tests and whose second phase fixes each one. If no tests fail, the second phase has an empty list to work from. Now suppose the fixing phase returns a count of unresolved failures that the final phase never looks at. These are two structural flaws to search for, a possibly empty list that a phase relies on and a returned value left unused or unchecked, when reviewing a dynamic workflow in Claude Managed Agents (beta).